OAuth on the MCP server is one of the layers that protect a request through an MCP tunnel in Claude Enterprise. It's a sign-in on each Model Context Protocol (MCP) server, and you should require it on every server that the tunnel reaches, in the way the MCP authorization specification describes. Its job is to block unauthorized use of MCP tools by traffic that has already got to the server. Check as well whether your setup needs OAuth sign-in set up through the tunnel.